Admins who manage devices with Intune, GPO (Group Policy), or Jamf can use those same tools to distribute policy templates, which they first export from a setup UI. Where the environment is air-gapped, that is, cut off from outside networks, an offline installer is available. Anthropic announced both options on June 22, 2026 for deploying Claude Desktop through AWS, Google Cloud, and Microsoft Foundry.